Seeing `` `tool_result` blocks must come before other content `` does not prove that the late result is misplaced inside its own message. A late result is an async call's `tool_result` sent after its running result. The Claude Messages API can return this 400 error when that block opens its `user` message, provided another `user` message with text or an image sits right before. The API merges the pair, so the text below precedes the result:

```json
[
  {"role": "user", "content": [{"type": "text", "text": "Is the crawl done?"}]},
  {"role": "user", "content": [{"type": "tool_result", "tool_use_id": "toolu_crawl_1", "status": "completed", "content": "Crawled 40 pages."}]}
]
```